**Is it fair to set Fable 5.2's $4.82 beside Fable 5.1's $5.69 per research task?**

**Answer:** Those two figures cover different task sets. In Anthropic's November 3, 2026 DeepResearch Bench II measurement, $5.69 USD is Claude Fable 5.1 at `high` effort over all 50 tasks, while pre-release Claude Fable 5.2 ran only 46, without the four biology tasks. Use the costs per task over those same 46:

- Claude Fable 5.2: $1.49, $2.16, and $4.82 USD at `low`, `medium`, and `high`
- Claude Fable 5.1: $3.85, $4.82, and $6.18 USD at the same three levels
- Claude Opus 5.5 at `medium`: $1.69 USD
- Claude Sonnet 5.5 at `high`: $1.13 USD

The matched pair at `high` is $4.82 versus $6.18 USD. All figures are model tokens at list prices, averaged over three runs.